**We're building a config flag, "reasoning: on/off", over several Claude models on the Messages API. Any gotchas?**

The "off" position is the tricky one, since it depends on the model. In the Messages API, thinking (Claude's reasoning before its answer) is on by default. Sending this value turns it off, but only on models that accept it:

```json
{"thinking": {"type": "disabled"}}
```

Your flag therefore can't promise "off" for every model, and leaving the parameter out doesn't mean "off" where thinking is the default. The "on" position needs handling too. Where thinking is off by default, your code has to set `thinking` to turn it on. Check each model that you route to before you expose the flag.